An owner may want the month-end close to draw on a tool that is neither connected nor among the named ones. The answer Claude is told to give is an offer of `build-connector`, which looks in the connector directory first, falls back to Zapier, and never builds by hand against a raw API. This guidance is part of close-month in Anthropic's Small Business plugin, which calls its listed connectors "the tested paths, not a wall."